# Interview question with a model answer: managing an existing agent (Claude Managed Agents, PHP SDK)

**Question.** "You hold `$agent`, an agent created earlier with Claude Managed Agents through the PHP SDK's `$client->beta` calls. Change its system prompt, show its history, then archive it. Explain each step."

**A strong answer** begins with the pattern shared by the three calls. `update`, `versions->list` and `archive` each take the agent ID first, as a positional argument with no name in front of it.

The prompt change comes first:

```php
$updatedAgent = $client->beta->agents->update(
    $agent->id,
    version: $agent->version,
    system: 'You are a helpful coding agent. Always write tests.',
);
echo "New version: {$updatedAgent->version}\n";
```

The candidate should say that nothing was edited in place. An agent is immutable per version, so an update that changes it produces a new version, which `$updatedAgent->version` reports.

The history comes from the versions list, walked item by item with `pagingEachItem()`:

```php
foreach ($client->beta->agents->versions->list($agent->id)->pagingEachItem() as $version) {
    echo "Version {$version->version}: {$version->updatedAt->format(DateTimeInterface::ATOM)}\n";
}
```

Each line prints a version beside its `updatedAt` timestamp in ATOM format.

Archiving is a single call whose return value is the archived agent:

```php
$archived = $client->beta->agents->archive($agent->id);
echo "Archived at: {$archived->archivedAt->format(DateTimeInterface::ATOM)}\n";
```

**What the interviewer listens for:**

- The update passes the ID positionally, then `version:` and `system:` as named arguments.
- The new version is read from the update's result, `$updatedAgent`.
- Versions expose `updatedAt`, while the archived agent exposes `archivedAt`, and both are printed with `format(DateTimeInterface::ATOM)`.